**Questions and Answers About Decagon and Claude**

**What does Decagon make?**
Decagon is a software platform that powers customer support. With Claude, it creates AI agents that give hyper-personalized, 24/7 customer service.

**How does it fit with an enterprise's current tools?**
It integrates with existing ticketing systems and customer databases. Enterprises can then deliver white-glove support at scale, covering simple inquiries as well as complex processes that previously required human agents.

**Why is Claude the model behind the agents?**
Decagon compared various AI models and picked Claude for two reasons. One was enterprise-grade security. The other was Claude's ability to take in complex instructions and act on them.

**Has a measured improvement been reported?**
Yes. According to Anthropic's case study of Decagon, the company cut over-inferencing rates by 70% with Claude.

**What does a deployment look like in practice?**
Substack, a self-publishing platform, is one Decagon customer. Its agents help writers with questions specific to the platform, troubleshoot publishing issues, and explain the options for monetization.

**Does Decagon intend to stop at support?**
Its stated vision is broader. Decagon envisions AI agents that proactively guide customers to success, educate prospects, handle sales qualification, and speed up onboarding. CTO Ashwin Sreenivas described the reasoning: "We're in the business of understanding how organizations want to interface with their customers. Once we understand that core DNA, we can help scale it across every touchpoint."